**Is the List Skill Versions response a bare array?**

*My parser treats the body from the Claude API's skill versions call as a JSON list, and I assumed that was right. What shape is it really?*

It is an object with two fields, so iterating over the top level won't give you versions. `GET /v1/skills/{skill_id}/versions` returns:

- `data`: an array of `SkillVersion` objects, which holds the results you want.
- `next_page`: either a string token for fetching the following page, or `null`.

Point your loop at `data`. Type `next_page` as nullable, because it carries `null` once no more results are available, and a string when you have a token to pass as `page` on the next request.